**Lesson: letting a Claude API 400 message tell you the fix**

Several different mistakes share the status 400 and the type `invalid_request_error`, so the message text is what separates them.

Consider a message that reads "This model does not support assistant message prefill. The conversation must end with a user message." A prefill is a final assistant message, written by the developer, for the model to continue. Claude 4.6 and later models and Claude Mythos Preview refuse it. Control the output with system prompt instructions, `output_config.format`, or structured outputs on models that support them.

A second message opens with a position such as `messages.1.content.0` and contains this text:

```text
`thinking` or `redacted_thinking` blocks in the latest assistant message cannot be modified. These blocks must remain as they were in the original response.
```

It can appear when the thinking blocks sent differ from those the API returned, and the position points to the offending block. In tool use, return each such block exactly as received, including one whose `thinking` field is empty. A filter on block type has to let both types through.

A third message says that a block is bound to a different conversation. It comes from the prefix check, a separate failure, and setting `prefix_mismatch_behavior` might not clear the modified-block error.

Keep the request ID beside each message you study. In the Anthropic Python SDK, an error exposes it as `request_id`, a successful response has `_request_id`, and `with_raw_response` reads other headers:

```python
client = anthropic.Anthropic()

message = client.messages.create(
    model="claude-sonnet-5",
    max_tokens=1024,
    messages=[{"role": "user", "content": "Hello, Claude"}],
)
print(f"Request ID: {message._request_id}")
```